**What do I do when an endpoint my app needs is nowhere in Claude's OpenID configuration?**

Take its URL from the endpoint list in Anthropic's general reference on OAuth endpoints and parameters, which covers what sign-in shares with Linked billing. That is the intended fallback whenever discovery leaves an endpoint out.

The starting point for signing in with Claude (beta) is still the discovery document:

```text
https://identity.anthropic.com/users/.well-known/openid-configuration
```

It publishes the configuration your app can read, including `issuer`, `authorization_endpoint`, `pushed_authorization_request_endpoint`, `token_endpoint`, `jwks_uri`, and the supported scopes. Look there first, and turn to the general reference for any endpoint that is missing.